**Q: We issue one long-lived refresh token and never change it. Is that fine for a Claude connector, or do we have to swap it out each time?**

Rotate it for public-client connections, which means issuing a new refresh token and invalidating the old one. Dynamic Client Registration (DCR) registers Claude as a public client, and a Client ID Metadata Document (CIMD) normally does too. The MCP authorization spec adopts OAuth 2.1's requirement that refresh tokens for public clients be either rotated or sender-constrained.

One detail matters when your authorization server rotates: return the new refresh token in the same response that invalidates the old one. Doing so helps avoid refresh failures for people using your remote MCP server in Claude.